Removal and replacement are the only two events that change an ID in the Claude Tag API, a beta for Claude Enterprise organizations. The IDs in question are the `slch_` ID of a Slack channel and the `slws_` ID of a Slack workspace. In a removal, the channel or workspace is removed and then set up again. In a replacement, someone sets a channel up again in claude.ai while read-only mode is off, and that can replace the channel's settings record. After either event changes an ID, a request that uses the previous ID gets `404`.